**Recipe steps keep getting cited in pieces**

*My cooking app sends recipes to the Claude API as plain text with citations on. Some numbered steps have three sentences, and I want each step treated as one unit. How?*

Change the document type. With the citations feature, plain text and PDF documents are chunked into sentences automatically by default, and a chunk is the smallest unit Claude can cite. That is why part of a step can be cited alone.

A custom content document hands that decision to you. You supply a list of content blocks, and the API uses them unchanged, with no further chunking. Put one recipe step in each block. Bullet points and transcripts are other typical cases where this control over citation granularity helps.